**I'm new to Claude Code. Once it fixes something, do I still switch to my git client to branch, commit and write up the pull request?**

You don't have to. Claude Code handles the full git flow: it creates branches, writes commits with conventional messages, and opens pull requests (PRs) with proper summaries. A single request can cover both the fix and all the git work that follows:

```
fix the off-by-one, commit with a conventional commit message, and open a PR
```

If the fix is already done, stay in Claude Code and type "commit this with a good message and open a PR". This helps most when the change took five minutes and the commit message, branch and PR description would take fifteen. Do look over the diff before committing, since Claude can be confidently wrong.